The single agent loop kit's support-desk example, a support agent with a router and six subagents, was run on a real model twice, by one person on one model. The first run covered the audit, a twelve-task baseline and the returns fold (a fold turns a subagent into a skill and tools in the main agent). The second covered a seventeen-task baseline and `diagnostics` called as a tool. Both are recorded as they came out in `examples/support-desk/example-run/`. Each write-up says what was removed from it after the run and what its run did not show.